The 5-minute prompt cache on Claude Sonnet 5 cost $0.60 USD per session with no pauses, $0.69 USD with 5% of turns paused, and $0.99 USD with 10% paused in Anthropic's 20-issue triage measurement of August 23, 2026. The 1-hour cache cost $0.70, $0.70, and $0.71 USD in the same three conditions. Cache reads were priced at $0.20 USD per million tokens, the Claude Sonnet 5 rate. The two settings came out level at 5% because the pauses in that random draw landed on small prefixes.